A few minutes is the expected wait for one fix in the Sentry autofix quickstart from anthropics/claude-quickstarts, and Seer, Sentry's root cause analysis, can take five on its own. The trial run begins in the demo app:

```bash
npm start
npm run break
```

That produces a new Sentry issue, whose short ID can be found in Sentry or with the Sentry plugin. The ID is then passed to `npm run fix -- <SHORT-ID>` in the quickstart folder. The app being broken and repaired is `demo-app/`, copied beforehand into a GitHub repository of its own.